**How a workload obtains an Okta identity token for the Claude API**

Workload Identity Federation (WIF) lets a workload trade a signed JSON Web Token (JWT) from an identity provider for a short-lived Anthropic access token. Providers differ in how the workload comes to hold that JWT. AWS, Google Cloud and Kubernetes are platform-native: they place a token inside the runtime, as a projected file or behind a local metadata endpoint. Okta puts nothing in the runtime. The workload requests a JWT from Okta's token endpoint and hands it to the Anthropic SDK as the identity token.

When the Okta service app authenticates with `private_key_jwt`, the request is a form-encoded POST to `{OKTA_ISSUER}/v1/token`, where `OKTA_ISSUER` is the issuer URL of the custom authorization server. It carries four fields:

| Field | Value |
|---|---|
| `grant_type` | `client_credentials` |
| `scope` | a granted scope, such as `anthropic.access` |
| `client_assertion_type` | `urn:ietf:params:oauth:client-assertion-type:jwt-bearer` |
| `client_assertion` | an RFC 7523 JWT signed with the Okta app's private key |

Okta answers with JSON, and the `access_token` field holds the identity token.

A second token with the same field name appears one step later. When Anthropic accepts the Okta JWT, the exchange returns its own `access_token`, which begins with `sk-ant-oat01-`, along with `expires_in`, measured in seconds.

Because the Anthropic token is short-lived, the exchange repeats. In SDKs where the identity-token option accepts a token provider (code that supplies the JWT on request), the SDK invokes the provider whenever the Anthropic access token nears expiry. Each invocation should yield a fresh Okta token, not one cached indefinitely.